A consultant has a presentation open in PowerPoint and is working with a Claude Cowork plugin from Anthropic's financial-services repository. He wants edits made in the document in front of him and wonders which route applies. The pptx-author skill, which writes a .pptx file to disk, says it should not be used here. When the `mcp__office__powerpoint_*` tools are available, as in Cowork plugin mode, Claude is told to use those instead, because they drive the user's live document with review checkpoints. The pptx-author skill describes itself as "the file-producing fallback for headless runs," meaning managed-agent sessions with no open Office app. The deciding test is whether the `mcp__office__powerpoint_*` tools are available.